**Why `after_id` works in one request and fails in another**

On the stable Files API, sending `after_id` or `before_id` to `GET /v1/files` returns a 400 error. Yet a request without `files-api-2025-04-14` can still succeed with them and get back `has_more`, `first_id` and `last_id` as well as `next_page`, provided it doesn't also send `page` or `ids[]`. Every other response follows the stable shapes, and newer Managed Agents beta versions drop this allowance. The cause is the header `anthropic-beta: managed-agents-2026-04-01`.